**Telling from the error text that a server tool was dropped**

Trimming the tool list between Claude API requests is risky while a server tool has not yet run, a state visible as a `server_tool_use` or `mcp_tool_use` block lacking its result block. If the trimmed list loses that tool, the request fails with `was found without a corresponding ... block`, and the final words of the message reveal the removed definition. One ending names the tool, for instance ``but no `web_search` tool was provided``, following the form ``but no `<name>` tool was provided``. The other ending reads `is not available after the last message`.